**The Zoom Video SDK for Web's `user-removed` event passes an array, yes? Any other listeners worth wiring up?**

Yes, the complete example in the video-sdk skill of the partner-built Zoom plugin, in Anthropic's knowledge-work-plugins repository, treats that payload as an array and cleans up with `payload[0].userId`. Besides `peer-video-state-change`, which handles participants' video changes, the example registers three listeners. `user-added` is where you create a UI container for a new participant, `user-removed` is where you clean up after one who left, and `connection-change` reports `payload.state`.

```javascript
client.on('user-added', (payload) => {
  // Create UI container for new user
});

client.on('user-removed', (payload) => {
  stream.detachVideo(payload[0].userId);
});

client.on('connection-change', (payload) => {
  console.log('Connection state:', payload.state);
});
```